Whether Claude Code denies tool calls instead of pausing for approval at a permission prompt is decided by the user or by an organization, and never by the repository being worked on. An individual turns the behavior on through user settings, while an organization does so through managed settings. Repositories have no way to enable it for someone. The setting that carries this restriction is `permissions.denyInsteadOfPrompting`, available from Claude Code 2.1.319.